**Q: The argument is right there in the JSON body. If a client forgets the matching `Mcp-Param-` header, can my MCP server be lenient and run the tool?**

No, SEP-2243 does not allow that. Under this MCP proposal for the Streamable HTTP transport (created 2026-02-04), a tool parameter marked with `x-mcp-header` is mirrored into a custom `Mcp-Param-{Name}` header. A client that omits the header while the value is in the body is non-conforming, and the server MUST reject the request. Rejections for missing or invalid custom headers MUST use HTTP status `400 Bad Request` with JSON-RPC error code `-32001` (`HeaderMismatch`).

After such a rejection, the client SHOULD call `tools/list` to get the current `inputSchema` and retry. SEP-2243 is Final and historical, and the current MCP specification is authoritative.